The GitHub App for Claude, used by the Claude Code GitHub Action (anthropics/claude-code-action), has no workflow write access. As a result, asking Claude to update workflow files through the action does not work. The restriction exists for security reasons: it keeps Claude from modifying CI/CD configurations in ways that could create unintended consequences. The action's FAQ adds, "This is something we may reconsider in the future."